Deciding whether a failed Claude API call gets another attempt is handled for Rust programs by the beta Anthropic Rust SDK. It tries again after connection errors, timeouts, 5xx server errors, and responses with status 408, 409 or 429. The response can overrule that list: a value of `true` or `false` in the `x-should-retry` header takes precedence over the status code. Certain calls that create resources follow a tighter rule, so `client.messages().batches().create()`, for one, is resent only when it got a 429 or could not connect.